A platform engineer reviewing a colleague's research bot notices that the agents reading random websites can also run shell commands and touch files. He asks whether they need all that.

They don't. In a Managed Agents orchestrator team (beta `managed-agents-2026-04-01`), a frontier orchestrator plans while cheap workers read the web. Limiting each worker to `web_search` and `web_fetch` keeps the cheap model from wandering into bash or the filesystem. The limit is also the security boundary. Workers take in arbitrary, untrusted pages, so the right blast radius for that input is an agent that can only search, fetch and report back. The orchestrator, which reads those reports, is given no tools of its own.

In the Python SDK, the worker's `tools` argument to `client.beta.agents.create` disables everything and re-enables the two web tools:

```python
tools=[
    {
        "type": "agent_toolset_20260401",
        "default_config": {"enabled": False},
        "configs": [
            {"name": "web_search", "enabled": True},
            {"name": "web_fetch", "enabled": True},
        ],
    }
]
```